**Is there a naming pattern for error-code classes in the Claude API SDKs, or must I memorize each one? PHP and C# mostly.**

There's a pattern: each error code gets a class or constant named after it, with each language's own conventions. Take `enforced_spend_limit_reached`, the code for the monthly spend cap. PHP calls it `Anthropic\EnforcedSpendLimitReachedException`, and C# calls it `Anthropic.Models.AnthropicEnforcedSpendLimitReachedException`. The others:

- Java: `com.anthropic.models.EnforcedSpendLimitReachedException`
- Python: `anthropic.EnforcedSpendLimitReachedError`
- TypeScript: `Anthropic.EnforcedSpendLimitReachedError`
- Ruby: `Anthropic::EnforcedSpendLimitReachedError`
- Go: `anthropic.ErrorCodeEnforcedSpendLimitReached`
- Rust: `ErrorCode::EnforcedSpendLimitReached`

The name follows the code, but the namespace may not carry over, since classes for other codes might sit elsewhere in the SDK. These names assume the latest SDK version, and a code's class doesn't catch error events sent inside a running stream.